**Acceptance criteria: batch collector service (Claude Message Batches API, Go SDK)**

The collector waits for an asynchronous batch of Messages API requests to finish and stores Claude's replies. It is accepted when all of the following hold.

**AC-1, waiting.** The service calls `client.Messages.Batches.Get(ctx, batch.ID, anthropic.MessageBatchGetParams{})` in a loop, stops on a non-nil error, and leaves the loop once `batch.ProcessingStatus` equals `anthropic.MessageBatchProcessingStatusEnded`. Between calls it runs `time.Sleep(60 * time.Second)` and logs `batch.RequestCounts.Processing`.

**AC-2, all outcomes.** "Ended" is not treated as "everything succeeded". For each `result` from `stream.Current()`, a type switch covers four cases:

```go
switch r := result.Result.AsAny().(type) {
case anthropic.MessageBatchSucceededResult:
    for _, block := range r.Message.Content {
        if text, ok := block.AsAny().(anthropic.TextBlock); ok {
            replies[result.CustomID] += text.Text
        }
    }
case anthropic.MessageBatchErroredResult:
    fmt.Println(result.CustomID, r.Error.Error.Type, r.Error.Error.Message)
case anthropic.MessageBatchCanceledResult:
    fmt.Println(result.CustomID, "canceled")
case anthropic.MessageBatchExpiredResult:
    resubmit = append(resubmit, result.CustomID)
}
```

**AC-3, text extraction.** Replies come from two `AsAny()` calls, one on the result to obtain the succeeded variant and one on each content block to obtain a `TextBlock`, whose `Text` is stored. Blocks of other types are skipped.

**AC-4, resubmission policy.** Expired requests are queued for a new batch. Requests whose error type is `"invalid_request_error"` are held until someone fixes them.

**AC-5, stream health.** `defer stream.Close()` follows the `ResultsStreaming` call, and `stream.Err()` is checked after the `for stream.Next()` loop. A non-nil value there marks the collection run as failed, separately from the per-request errors logged under AC-2.